**Deciding whether to enable search for dosing answers**

A developer building on a model such as Claude Opus 5.6 faces a trade-off when users ask about children's over-the-counter doses. Providing web search, for instance the web search tool, lets Claude check the label first, at the price of more latency and search costs. Leaving search out means users receive no dose, only a pointer to the label's dosing chart, a pharmacist or the child's doctor. Both outcomes come from Anthropic's medication dosing block once the model's version is in the system prompt.